`userEmail`, `userVanityName`, `userSummary` and `bulkUpdateFeature` are Zoom Users API operations whose paths contain no user ID. In the order given, they check a user email, check a user's PM room, get the user summary and bulk-update features for users. The partner-built Zoom plugin in Anthropic's knowledge-work-plugins repository shows three of them as GET requests and the bulk update as a POST.

```
GET  /users/email        userEmail
GET  /users/vanity_name  userVanityName
GET  /users/summary      userSummary
POST /users/features     bulkUpdateFeature
```